Strict tool use (`strict: true` on a Claude API tool definition) involves a temporary cache of tool schemas. The API compiles each tool's `input_schema` into a grammar, and the schema stays cached for up to 24 hours since its last use. The 24-hour limit is measured from the most recent time the schema was used, not from the first request that contained it.